For a discounted cash flow valuation that comes with sensitivity analysis, the Daloopa plugin for Claude includes a skill called `dcf`. Valuation appears in two of the skill descriptions on Daloopa's Claude marketplace listing. The `comps` skill covers implied valuation as part of trading comparables analysis, and the discounted cash flow method belongs to `dcf`.